A strategist at a rival fund manager is writing a briefing for her board on competitors' long-range plans for AI. She needs to state accurately how high one large firm says it is aiming, and in which parts of its business.

T. Rowe Price's stated ambition, given in the September 10, 2026 announcement of its expanded use of Anthropic's Claude, is to lead the investment management industry in how AI is applied in three places: to investing, to running the firm, and to serving clients. Her briefing should present this as the firm's own goal rather than an achieved position. The Claude work is one part of it: as of the announcement, portfolio managers and analysts were working with Claude and Claude Cowork on research, and developers were building investment tools with Claude Code.